When both humans and agents update a website, a team may want those updates to stay on-brand and each change to be traceable in an audit log. Setting roles, approvals, page branches, and staging achieves both, according to the Claude Marketplace listing for Webflow. These four settings make up what Webflow's listing calls agent controls.